**Cutting off advice in turn twelve without editing history**

Say a coding session has used up its allowance of consults by turn twelve. The application, which has been tallying them client-side, sends the next Messages API request without the advisor in `tools`, and it need not strip earlier `advisor_tool_result` blocks from the messages. If that request also returns thinking blocks from previous turns, the API can answer with a 400 error unless `prefix_mismatch_behavior` is `"drop_block"`. This is how a conversation-level budget works for the beta advisor tool, `advisor_20260301`, which lets an executor model consult a stronger model.